**Q: Our Managed Agents setup fetches pages fine on the Claude API. If we port it to Microsoft Foundry and pick Anthropic hosting, does it carry over?**

Don't plan on it. For Claude's web fetch tool on Microsoft Foundry, the Messages API is the only API with listed availability, and that holds for deployments hosted on Anthropic and hosted on Azure alike. Anthropic hosting widens the tool versions you can use, but the listed API stays the same.

Managed Agents availability for web fetch is listed for three platforms: the Claude API, Claude Platform on AWS, and Claude Models on Google Cloud (Anthropic managed). On Foundry, add a `web_fetch` tool to a Messages request's `tools`. Azure-hosted deployments take only `web_fetch_20250910`, while Anthropic-hosted ones support all versions.